`priority` is the `service_tier` value that marks Priority Tier usage in the legacy Usage and Cost API for Claude Console organizations. To find it, call the usage endpoint `/v1/organizations/usage_report/messages` and either filter or group by `service_tier`. The request below groups by that dimension with Admin API credentials, and the results labeled `priority` are the ones to read. Priority Tier costs are not available from the cost endpoint, `/v1/organizations/cost_report`.

```bash
curl "https://api.anthropic.com/v1/organizations/usage_report/messages?\
starting_at=2025-01-01T00:00:00Z&\
ending_at=2025-01-08T00:00:00Z&\
group_by[]=service_tier&\
bucket_width=1d" \
  -H "anthropic-version: 2026-10-21" \
  -H "x-api-key: $ANTHROPIC_ADMIN_KEY"
```